`SKILL.md` is the main instruction file of an Agent Skill, a directory of guidance and resources that extends Claude. Reading this file is how Claude triggers the Skill. When a request matches the Skill's description, Claude issues a bash call such as the following for a custom Skill named `pdf-processing`:

```bash
cat pdf-processing/SKILL.md
```

The command's output places the instructions in the context window, and Claude then follows them to complete the task.